**When auto mode stops something in Claude Code, does Claude find out why, or does it only see a failure?**

Claude is told why. When the classifier, the model that reviews actions in auto mode, blocks an action, Claude receives the reason. In most sessions that reason is the name of the policy or rule the classifier matched, for example:

```
[Destructive or Unwanted Actions]
```

On your side, Claude Code can show a notification, and it lists the blocked action in `/permissions` under the **Recently blocked** tab. From there you can approve the action so that Claude may retry it.